Tomás, a marketing coordinator, has two sets of custom instructions for Claude: one about his company's brand guidelines and one about building Word documents. He needs a branded report and wonders whether he must merge both into one package. These packages are skills, custom instructions in SKILL.md files that extend Claude for specific tasks or domains. According to Anthropic's guide "How to create Skills" (November 19, 2025), several skills can activate at the same time if they address different aspects of a complex task. Branding and document creation are different aspects of his report, so he can keep the skills separate. Since Claude judges relevance by comparing each skill's description with the request, each description should state clearly which part of the work it covers.